**Weird one: Claude API response has a `server_tool_use` block for `web_fetch` with no result after it, and `stop_reason` is `"tool_use"`. Did the fetch fail?**

Check whether the response also has a `tool_use` block for a client tool, one that your application executes. When Claude calls a server tool and a client tool in the same group of parallel tool calls, the server-side loop gives control back to you before the server tool runs. That produces exactly this shape: `stop_reason: "tool_use"` and a `server_tool_use` block with no result block yet. The fetch is waiting rather than broken. Run your client tool and return its output as a `tool_result` block; the API then runs `web_fetch`. Don't build a `tool_result` for the server tool yourself.